Workspace administration through the Admin API lets code create, list and archive Claude Platform workspaces, and add, update or remove their members. A workspace separates the API usage of one project, environment or team within an organization. All of these endpoints are part of the Admin API, so each call needs Admin API credentials. Workspaces and organization members are not resources that live inside a workspace: both are managed one level up, at the organization.